Picture three `tool_result` blocks sent for a single build call to Claude Fable 5.2 on the Messages API. One sits in the `user` message directly after the call, a second comes later with `status: "running"`, and a third carries the finished output. Async tools, which select models support, have names for these by timing. The block right after the call is the first result, and the other two are late results. The late one that still says `status: "running"` is called a progress update.